An agency that manages several client accounts does not have to put its question to each account separately. A single question in Claude can cover all the client accounts that the agency manages. This is offered by the Campaign Monitor plugin in the Claude marketplace, which connects Claude to the Campaign Monitor marketing platform for reporting on, auditing and drafting campaigns.